**Runbook: before you walk away from a cost-cutting climb**

Use this when a hill-climb (the repeated run, read, edit, re-run loop against a fixed eval for a Claude-powered app) will be paused and picked up in a later session. The example assumes the aim is cheaper requests with accuracy unchanged.

**1. Open `_state.json` and look for the goal.** It should contain an entry of this form:

```json
"approve_each_round": false,
"goal": {"target": "cost_usd", "direction": "lower", "hold": ["accuracy"]}
```

If the goal is absent, add it now. A resumed session without a recorded goal can go back to climbing the quality score, and it does so silently.

**2. Read the entry as the loop will.** `target` names the metric that the analyzer, the component proposing each round's change, aims at. The stopping condition is written in terms of that same metric, so it should speak about `cost_usd`. Accuracy appears under `hold` because it is now a guardrail: it must stay within noise of baseline, and rounds are not spent raising it. Every other metric that the eval records is a guardrail too.

**3. Check `perf_fields` in the same file.** A cost goal needs `cost_usd` there. Do not assume it is present, since it may never have been selected as a display column when the eval was made in build-eval. The goal forces the column regardless of that earlier choice. For a latency goal the required field is `latency_s`.

**4. On resuming, compare the first proposal with the goal.** A proposed change that aims at higher accuracy and says nothing about cost is a reason to recheck step 1.